**Predicting whether an MCP client and server can connect**

A Model Context Protocol (MCP) connection fails on era grounds only when one side supports nothing but per-request `_meta` (modern, `2026-07-28` and later) and the other supports nothing but the `initialize` handshake (legacy, `2025-11-25` and earlier). It does not matter which of the two is the client, since both directions fail. If either side implements both schemes, which is termed dual-era, the pairing works. These outcomes are recorded in the compatibility matrix of revision `2026-07-28`.